**An agent removed a memory file: when does the store follow?**

The store follows only after a second look. A self-hosted Claude Managed Agents (beta) worker waits for a later sync to confirm that the file remains missing, then deletes it from the memory store. An operator can forbid store deletions altogether without affecting uploads or downloads. The confirm-then-delete behavior is the default `"enabled"` (Go's zero value, `environments.MemorySyncDeletionsEnabled`) and the never-delete behavior is `"disabled"`, both values of the `EnvironmentWorker` option `memory_sync_deletions` in Python, `memorySyncDeletions` in TypeScript and `MemorySyncDeletions` in Go.